Marcus, a corporate paralegal, has two tasks on the sale of a family business. The directors must approve a step without holding a meeting, and the buyer needs a list of the contracts large enough to require disclosure.

Both tasks have an agent in the `corporate-legal` plugin of Anthropic's Claude for Legal. For the approval, the Board Consent Drafter writes unanimous written consents in house format and includes precedent search:

```
/corporate-legal:written-consent
```

For the list, the Material Contracts Schedule Builder assembles the disclosure schedule from diligence findings, measuring them against the threshold set in the purchase agreement:

```
/corporate-legal:material-contract-schedule
```

Marcus passes both documents to the supervising attorney, since Claude for Legal outputs are drafts for attorney review and not a substitute for a lawyer.